**Q: So my Skills call finished and apparently made an Excel file, but I've been poking around the response and can't find the ID I need to download it. Where is it hiding?**

A Skills request returns a response whose structure differs from that of the standard Messages API, according to the CLAUDE.md of the Skills cookbook in anthropics/claude-cookbooks. The file IDs sit at `bash_code_execution_tool_result.content.content[0].file_id`.

You do not have to walk that path by hand. The cookbook's `file_utils.py` module has `extract_file_ids(response)`, which handles the beta response structure, and the same module provides `download_all_files`.

```python
from file_utils import extract_file_ids, download_all_files
file_ids = extract_file_ids(response)
```